**Why do edited conversations pass in the Message Batches API but fail as direct requests?**

*A Claude Opus 5.6 conversation returns the thinking-signature 400 when I send it directly, yet the same payload doesn't error in a batch. What's going on?*

Batches use a different default for the history-editing check, which flags thinking blocks produced before the system prompt, tools or an earlier message changed. When `prefix_mismatch_behavior` is unset, the Message Batches API drops the failing blocks and the item doesn't fail. On some models it can let those blocks through. A batch item ends as `errored` on this check in one case only: you set `prefix_mismatch_behavior: "error"`. If you want batches to expose history edits, set that value in `thinking.block_binding` under the beta `thinking-binding-controls-2026-08-01`.